A DevOps lead at a retailer works entirely with Google Cloud projects and `gcloud` logins. She wants to see how a queued job for a self-hosted Claude sandbox gets marked as received on that setup.

On Google Cloud (Anthropic managed), the beta Acknowledge Work endpoint sits under `claude.googleapis.com`, with the project and workspace in the URL:

```bash
curl https://claude.googleapis.com/v1/projects/$ANTHROPIC_GOOGLE_CLOUD_PROJECT/locations/global/workspaces/$ANTHROPIC_GOOGLE_CLOUD_WORKSPACE_ID/invoke/v1/environments/$ENVIRONMENT_ID/work/$WORK_ID/ack \
    -X POST \
    -H 'Content-Length: 0' \
    -H 'anthropic-version: 2026-10-21' \
    -H 'anthropic-beta: managed-agents-2026-04-01' \
    -H "Authorization: Bearer $(gcloud auth application-default print-access-token)"
```

Authentication is a bearer token printed by `gcloud auth application-default print-access-token`. The example also sends `Content-Length: 0` with the version and beta headers. The call changes a work item from `queued` to `starting` and removes it from the queue. Direct use is optional, since the pre-built environment worker in the SDKs and CLI invokes the endpoint automatically.